Test user removal in Sign in with Claude (beta) comes with a caveat about tokens. The **Test users** list determines who can sign in to an OAuth app that's in testing, yet taking an address off it might leave earlier tokens usable. Any tokens that your app holds for that person might work until they expire.